**Question:** Go service, platform offering EFS. Which field shows a customer's approval, and do I poll it or wait for events?

**Answer:** Poll it. On a schedule, retrieve each customer's user profile and read `Programs.Efs`. That's the spelling in Go and C#; the field is otherwise written `programs.efs`. It tells you where the customer stands with Enterprise Frontier Safeguards (EFS).

Status change events are a useful addition, because one can prompt you to check a customer before the next scheduled run. They don't report every change, though, so a design that relies only on events will miss some. Run the scheduled retrieval for every customer, and use events as a trigger for extra checks between runs.